`post()` combined with `json_body()` calls an endpoint for which the Anthropic Rust SDK (beta) offers no method. You give `post()` the path and `json_body()` a reference to the body:

```rust
let body = json!({ "name": "my-widget" });
let widget: Value = client.post("/v1/widgets").json_body(&body).await?;
```

Here `/v1/widgets` is the example path, and the body is a JSON object with one `name` field. After `.await?`, the variable `widget` holds the response as a `Value`.